Finding a misconception hidden under someone's confusion takes careful reasoning about what that person knows, and more room to reason sharpens the result. Claude offers an optional way to get it: Claude Opus 5.5 works through the problem one step at a time before it answers, and that thinking is visible to the user along the way. The feature is called Extended Thinking, and the diagnosis can also be run without it.